**Shrinking an agent's history after async work has finished**

An agent has finished all of its async tool calls and its history has grown large, so the developer wants to compact it. On the Claude Messages API, the supported route is to compact at a token threshold with the edit named `compact_20260112`. The on-demand route stays closed: any running result or late result left in `messages` makes the API answer with a 400 error, whether or not a call is still active. The parameter that triggers this error is `compaction`, which isn't the same thing as the edit.